A Claude Platform on AWS API key is one of two credentials that authenticate requests to Claude Platform on AWS, the Anthropic-operated Claude platform reached through an AWS account. The other option is AWS IAM with SigV4. Amazon Bedrock has a parallel pair of choices for both `bedrock-mantle` and `bedrock-runtime`: AWS IAM (SigV4) or an Amazon Bedrock API key.